**I've used Claude Code for a few weeks and I'd like more detail on what happened during a turn. Is there a fuller view of the session somewhere?**

**Ctrl + O** expands the Claude Code display to the verbose, full transcript view. The transcript is where tool calls appear. A tool is a capability Claude can invoke, such as reading a file, editing, running bash or searching the web, and each call shows up in the transcript so you can see exactly what happened. Should Ctrl + O not respond, check `?` in the session, since the shortcut list changes slightly from one terminal or IDE to another.